**Q: Which financial numbers does Anthropic's earnings-preview skill flag ahead of a quarterly report?**

Five groups of financial metrics go into the "what to watch" framework that the skill has Claude build for the specific company:

- Revenue vs. consensus (analysts' collective estimate), both in total and by segment
- EPS (earnings per share) vs. consensus
- Gross, operating and net margins, and whether they are expanding or contracting
- Free cash flow
- Forward guidance vs. consensus

This framework is the second step of the earnings-preview workflow in the earnings-reviewer plugin of the `anthropics/financial-services` repository. That step pairs the financial list with operational metrics that vary by sector.